Teams that run pattern consistency audits repeatedly in Claude Cowork use the same two references each time: the inventory of components and the map of surface ownership. Both can stay attached for every audit, whichever design pattern Claude is checking for existing uses. The way to get this is to create a project from the design-system folder.